**The final proof.md of a siege run**

A run of `/math-proof:siege`, from the math-proof Claude Code plugin, ends in one document, proof.md, whose shape the FINALIZE BRIEF prescribes to the judge sub-agent. It opens with the problem's answer and the complete argument. Two short sections follow: "Status", which says plainly whether the main claim is fully proved and lists any gaps, and "Other routes". The brief's rule on gaps is that "a clearly-marked gap is worth more than a papered-over one."

The intended reader is a referee with no access to any other file in the run directory. Run files (`r*_q*`, `extra_q*`, `*.answer.md`, the verify report, notes, scripts) are never cited, and each argument relied on appears in full, rewritten from worker files where necessary.

The theorem is not always the newest goal in the run's claims ledger. Suppose the newest [GOAL] line is not PROVED, or is PROVED without certification by two [AUDIT] lines and its proof fails to survive the verify report and repairs. If the ledger also holds, in force, a PROVED [GOAL] line for a different claim, that goal (the most recent, if several) is the theorem and no lesser result. The raised goal follows as attempted, not as a gap, and Status identifies the main claim and says the raised goal was not reached.

A placeholder in the brief, `{PARTIALS_FIN}`, governs the boundary between the body and "Other routes". Here the tail means the steps after the rounds, R is the final round's number, and ESC_ROUND is the round from which larger waves are allowed. The placeholder is empty in the SHORT tail and whenever R < ESC_ROUND. In the FULL tail with R ≥ ESC_ROUND, "Other routes" holds only routes sketched or not pursued, and every PROVED reduction, reformulation or special case bearing on the goal goes in the body in full, the most general first.